**Worked example: sizing a PDF before asking Claude to summarize it**

A developer has a PDF on disk and wants to know whether it fits the context window of `claude-opus-5-6` before requesting a summary. The Claude API's token counting endpoint answers that question at no charge, because counting is free, subject only to a requests-per-minute limit. That limit is 5,000 on the Start usage tier, 10,000 on Build and 20,000 on Scale.

The first decision is how to supply the file. Token counting takes PDFs as base64 data only, and a `document` block with a `url` or `file` source is not supported. The PDF must satisfy the same requirements as it would on the Messages API. With the Python SDK, the developer reads the bytes, encodes them and places them beside the instruction:

```python
import base64
import anthropic

client = anthropic.Anthropic()

with open("/path/to/document.pdf", "rb") as pdf_file:
    pdf_base64 = base64.standard_b64encode(pdf_file.read()).decode("utf-8")

response = client.messages.count_tokens(
    model="claude-opus-5-6",
    messages=[
        {
            "role": "user",
            "content": [
                {
                    "type": "document",
                    "source": {
                        "type": "base64",
                        "media_type": "application/pdf",
                        "data": pdf_base64,
                    },
                },
                {"type": "text", "text": "Please summarize this document."},
            ],
        }
    ],
)

print(response.json())
```

The reply carries one total, in a form such as `{ "input_tokens": 2188 }`, for the request that contains both the document and the text prompt.

That figure serves two checks. The developer compares it with the model's context window to confirm that the prompt fits. Looking at it before sending also helps the application stay within the rate limits of its usage tier. The number is an estimate, so the input tokens used by the real summary request might differ by a small amount.